**Honestly, I expected risk detection in self-hosted Claude Managed Agents to give me only a high-risk label and leave the digging to me. Is there more detail somewhere?**

There is, two clicks down. The rows on the **Risk detection** page of the console, one for each risk and agent with high risk first, are the overview. Select a risk, and then select a session. You'll see three things for it: the finding, the evidence, and a recommended fix.

If the page still shows **Check running**, wait for the check to end. That can take several minutes, and the rows appear afterward.